Control over what a Claude-built desktop app may do sits in two places. Each user picks the permissions app by app, and Team and Enterprise admins can switch app permissions and full access on or off across their organization. Sending notifications and placing items in the menu bar or system tray are among the things these apps can do. They are Claude artifacts installed on Mac or Windows through "Install as app."